Whether a vendor made the request decides which of two paths a company takes with Anthropic. Picture a firm whose engineers work with Claude through a third-party coding assistant, and the maker of that assistant tells the firm to seek zero data retention or Enterprise Frontier Safeguards (a beta program) for requests sent through it. That firm should apply from the vendor's link. Had no vendor asked, the right path would be the standard one, called "Apply for Enterprise Frontier Safeguards".